**Does `session_id` mean the same thing on every Inference hooks request?**

*I'm designing our log schema and want one key that ties prompts, tool calls and uploads together.*

It works for the first two. In Inference hooks (Claude Enterprise only), a prompt frame and the tool call frame that follows share `session_id` wherever it is set. The tool call frame has a separate `request_id`, which is opaque.

Uploads are weaker. On a file frame (file checks are in beta and need **Check files** on), `session_id` is just the conversation identifier the app sent, or `null` when there's no session. It proves neither that the conversation exists nor that it belongs to the uploading member, so your AI security server shouldn't base a rule on it.